When a client asks a Model Context Protocol (MCP) server to read a resource URI with `resources/read`, the completed result carries the data along with parsing and caching information. Under the 2026-07-28 schema, the server supplies the data in `contents`, a string `resultType`, a numeric `ttlMs`, and a `cacheScope` set to either `"public"` or `"private"`. None of those four is optional. Metadata in `_meta` (a `ResultMetaObject`) may be left out, and extra keys beyond the named ones are accepted. The type that describes this object is `ReadResourceResult`.